# Questions and answers: the MCP Skills extension

**What is the extension called, and who looks after it?**
Its identifier is `io.modelcontextprotocol/skills`. It is an official extension of the Model Context Protocol (MCP), maintained by the Skills Over MCP Working Group. The published specification lives in the GitHub repository modelcontextprotocol/ext-skills.

**Is it finished?**
SEP-2640, the proposal for the extension, is Final. Support in SDKs and hosts is still being implemented.

**What does it let a server and a client do?**
A server exposes workflow instructions and supporting files. A client discovers which skills are on offer, retrieves their metadata and reads their contents, using the Resources primitive that already exists in MCP.

**Does it define a new skill format?**
The format comes from the Agent Skills specification (agentskills.io/specification), under which a skill is a directory containing `SKILL.md` and, optionally, supporting files. The extension's contribution is discovery and retrieval over MCP.

**How does a client ask what is available?**
It sends a `skills/list` request, and the result contains a `skills` array with an entry per skill.

```json
{
  "jsonrpc": "2.0",
  "id": 1,
  "method": "skills/list",
  "params": {}
}
```

**Can that request be sent exactly as shown?**
No. It is written for protocol revision `2026-07-28` or later and omits `_meta` to stay short. Every request MUST include the required request metadata.